If an API key, an auth token, a named profile and Workload Identity Federation variables are all set, the Anthropic CLI (`ant`) considers them in exactly that sequence and uses the first match. The key arrives through `ANTHROPIC_API_KEY` or `--api-key-stdin`, the token through `ANTHROPIC_AUTH_TOKEN` or `--auth-token-stdin`, and the profile name through `--profile` or `ANTHROPIC_PROFILE`. Starting with version 2.17.0, a profile can outrank the two exported variables, but only when it is named by the `--profile` flag; `ANTHROPIC_PROFILE` still loses to them.